# Design note: MCP servers and containers in a threaded agent loop

Our agent uses message threads, a beta feature of the Claude Messages API that stores the conversation on the server briefly. The first call is a create request with the whole conversation, and subsequent continue requests hold only new messages. The request builder has to know what to omit, what to repeat and what may vary.

**Omit on continue requests.** `system` and `tools` belong to the create request alone, together with whatever `cache_control` they carry.

**Repeat wherever used.** It is tempting to treat `mcp_servers` like `tools` and drop it after the first turn, but that is wrong. The API keeps no MCP server URLs, no MCP tokens and no container `id`. Each request that uses `mcp_servers` or `container` must include them.

**Keep identical.** Repeating these fields does not make them editable. `mcp_servers` is a fixed field, so its value must match on all requests, with one exception: each server's authorization token may differ between turns, which lets us send a refreshed token without a new thread. The `skills` in `container` are fixed as well. The other fixed fields are `model`, `tool_choice`, `thinking`, `context_management`, `output_config`, top-level `cache_control` and the set of `anthropic-beta` values. The builder computes all of them once per thread.

**Let vary.** `max_tokens`, `stop_sequences`, `stream`, `metadata` and `service_tier` may be set turn by turn, and the same holds for other fields that are neither create-only nor fixed. We treat `fallbacks` separately, since it follows special rules.